A staff engineer wrote a long design document for a new search feature that will ship switched off behind a flag. He does not want the status page to become a second, competing copy of his spec.

The project-artifact skill, a Claude Code plugin skill in anthropics/claude-plugins-official, tells Claude to summarize a design doc or spec and link to it, not replace it. If his document is itself a `claude.ai/code/artifact/...` page, Claude is told to read it with WebFetch, following the part of the skill's `SKILL.md` titled "Reading an existing artifact page".

The flag gets its own handling. When a change ships behind a build flag, the skill has Claude find it in the repo's feature-flag system and put it in the page's status banner.